Developers seeking inspiration for their own Claude skills, or wanting to understand different patterns and approaches, can browse working examples in three broad areas. Art, music and design represent creative uses; web app testing and MCP server generation represent technical ones; communications and branding represent enterprise workflows. One folder holds one skill, with Claude's instructions and metadata in a `SKILL.md` file. Anthropic publishes these examples in its anthropics/skills repository to show what the skills system can do.